Embedding-based retrieval over a tool catalog isn't provided by either built-in tool search variant in the Claude API, since one uses regex patterns and the other uses BM25 with natural language queries. A developer who wants embeddings or semantic matching can write the search themselves, expose it to Claude as a custom tool, and answer its calls with `tool_reference` blocks pointing to the chosen tools. Expansion into full definitions is still handled by the API, the same way as usual. This pattern is a custom tool search implementation.